A dependency license that is not permissive has to be flagged in an entry for Anthropic DevRel's Claude Code playground, and the entry's Dependencies table cannot be left unfilled. Names and assets belonging to third parties need clearance, plus a listing under Third-party notices. The name chosen for the entry itself must be free of trademarks. All of these conditions share the fourth checkbox of the pre-flight checklist in `.github/pull_request_template.md`, the pull request template of the GitHub repository anthropics/claude-code-playground.